**Q: I administer Claude Code for our organization. How do I give everyone a fallback claude.ai Project for usage reports when they haven't picked one?**

Set `attributionProjectPolicy` in managed settings. It is an object with one string field, `default`, which holds the Project's UUID or ID. In `managed-settings.json`:

```json
{
  "attributionProjectPolicy": {
    "default": "0189c4f2-7d3a-7b1e-9c5d-2f6a8b0e1d34"
  }
}
```

The key requires Claude Code v2.1.305 or later and has no default value. Claude Code sends this Project only when no earlier source, such as the `CLAUDE_CODE_ATTRIBUTION_PROJECT` environment variable or an `attributionProject` setting, has a valid value. The same sending conditions as `attributionProject` apply: claude.ai sign-in, direct Anthropic API use, no cloud session, and `CLAUDE_CODE_ATTRIBUTION_HEADER` not `0`. Reporting by Project needs a Claude Enterprise plan and eligibility for Project tags.